Glossary terms, master dimensions and measures are examples of governed assets in Qlik Cloud, and they can be managed through Claude. End-to-end lineage tracing is available over the same connection. The integration that provides asset management and lineage tracing appears in the Claude Marketplace under the name Qlik, and it works by connecting to the user's Qlik Cloud tenant.